Repetitive coding, design, debugging, and testing were among the tasks on which four U.S. organizations freed up time by using Claude Code, and their developers also spent less time on boilerplate. The savings appeared across the software development life cycle. IDC reported this pattern in a study that Anthropic sponsored, the IDC Business Value Solution Brief for Claude Code.